**cookbook-audit: wording to avoid and to use in a conclusion**

The cookbook-audit skill, which reviews notebooks in Anthropic's claude-cookbooks repository, pairs an "Avoid" example with a "Do" example for conclusions. Under "Avoid" it places generic summaries, illustrated by "We've demonstrated how the SDK enables...". Under "Do" it places actionable guidance, illustrated by "Consider applying this to X... Next, try Y...". The second example tells readers where to apply the material and what to attempt afterward.